**Q: Can I use the timings from the Claude Cookbook on latency optimization as estimates for my Claude Code or Agent SDK project?**

Treat them as a demonstration of method, not as estimates. The results published on November 2, 2026 came from a synthetic workload whose tools answered instantly, so real lookups add waits that the figures leave out. Testing focused on 5.5 models and the Messages API. The Agent SDK, Claude Code and other frameworks have their own latency levers, which the cookbook doesn't cover. Output speed, thinking and settings like fast mode can also change between model generations, so measure with an eval built on your own tasks and setup.